**I'm used to grabbing the first content block as the answer. With the advisor on, that gave me "Let me consult the advisor on this." Where's the real reply?**

Further down the array. With the advisor tool (Messages API, beta), the executor model may write some text, call the advisor model, and then keep writing, all inside one assistant message. This shortened example uses a Claude Opus 4.8 advisor:

```json
[
  {"type": "text", "text": "Let me consult the advisor on this."},
  {"type": "server_tool_use", "id": "srvtoolu_abc123", "name": "advisor", "input": {}},
  {"type": "advisor_tool_result", "tool_use_id": "srvtoolu_abc123",
   "content": {"type": "advisor_result", "text": "Use a channel-based coordination pattern..."}},
  {"type": "text", "text": "Here's the implementation..."}
]
```

The result's `tool_use_id` matches the call's `id`, which links the pair. The executor's continued work appears in the `text` after the result, so iterate over all of `content`.